# Worked example: documenting an auth module with Claude Code, then shipping it

Priya maintains a JavaScript service whose auth module has few comments. She works through the gap in one Claude Code session.

Her first prompt locates the undocumented code:

```text
find functions without proper JSDoc comments in the auth module
```

Next comes generation. She names JSDoc explicitly, since specifying the style (JSDoc, docstrings or another) is recommended. An `@` reference pulls a file into the conversation without waiting for Claude to read it, and one message can carry several of them. She types `@`, a suggestion menu opens, and Tab completes each path. Relative and absolute paths both work.

```text
add JSDoc comments to the undocumented functions in @auth.js and @session.js
```

The comments worth requesting are those for public APIs, interfaces and complex logic, and Priya wants examples in them, so she asks for a second pass followed by a check:

```text
improve the generated documentation with more context and examples
```

```text
check if the documentation follows our project standards
```

The work now needs a pull request. Saying "create a pr for my changes" would do it in one step, but Priya prefers the guided route. She asks Claude to summarize what she changed, sends `create a pr`, and then asks Claude to enhance the description with more context. Before submitting, she reads the generated pull request herself and asks Claude to point out potential risks or considerations.